A federation issuer is the Anthropic record that registers a Microsoft Entra tenant as a token issuer for Workload Identity Federation with the Claude API. For Azure managed identity workloads that receive v2.0 Entra tokens, it holds a name, the tenant's v2.0 issuer URL, discovery mode for `jwks`, and an accepted token lifetime of 86400 seconds:

```json
{
  "name": "azure-prod-tenant",
  "issuer_url": "https://login.microsoftonline.com/<TENANT_ID>/v2.0",
  "jwks": { "type": "discovery" },
  "max_jwt_lifetime_seconds": 86400
}
```

Replace `<TENANT_ID>` with the Entra tenant ID.